**I'm writing a cleanup job for plugins our CI pipeline published to Claude Enterprise. How should it decide which ones are ours to delete?**

Check `created_by`. The Plugins API inventory also holds plugins that members and administrators added in claude.ai, and deletion is permanent. A plugin counts as your pipeline's only if `created_by` is an `api_actor` whose `api_key_id` belongs to one of the pipeline's keys:

```json
{ "type": "api_actor", "api_key_id": "apikey_01Nq9vN6rT2zH7uW4bX5mR8s" }
```

Apply the same test to each version, reading every page of `GET /v1/organizations/plugins/{plugin_id}/versions`, because a delete also wipes versions other people uploaded. Any other value on the plugin or on a version, `null` included, means the job should not delete automatically.